# Memo to a Product Lead: The Measuring Budget Reached Its Reserve

*An illustrative memo from an engineer running a measured latency search, a staged comparison of speed changes on an eval, for a Claude API workload.*

You asked why charges continued after I said the search had ended. When we priced the plan we held part of the budget back, and spending has come down to that amount. This is one of four ways such a search ends. The others are finishing the plan (every lever measured, the sweep and the combinations run), reaching the speed target, and you telling us to stop.

In the first three cases, ours included, exploration halts but the closing stages go ahead. We choose two results (the fastest eligible setup at no more than today's cost, and the fastest within your cost limit), remove each kept change once, and re-run the results in a fresh pass. A stop from you is the exception: billing ends there, and we report whatever stands.

You will receive a side-by-side comparison of the two results, the configurations tied with them, and the baseline, which is our current setup. Each entry gives:

- seconds at the percentile we chose
- the second wait, meaning a wait tracked besides the main one, if the workload has one
- quality
- cost per task
- the number of full passes over the eval behind the figures

The report also itemizes what we never reached: levers we did not try, configurations we did not run and combinations we did not cross. Each comes with its expected size and the cost of testing it, and that list is included however a search ends. One possible outcome is that the baseline turns out to be both results, in which case the finding is "no changes recommended".